# Glossary: the five parts of a computer use environment

Claude's computer use tool (`computer_toolset_20260801` in the `tools` array of a Messages API request) depends on a sandbox that the developer runs. The sandbox gives Claude a safe place to use applications and browse the web. The terms below name its five parts.

**Virtual display.** A virtual X11 display server that uses Xvfb. It renders the desktop. What it draws is what Claude receives as screenshots, and it is the surface that Claude controls with mouse and keyboard actions.

**Desktop environment.** A lightweight user interface running on Linux, made of a window manager (Mutter) and a panel (Tint2). Its job is to give Claude a consistent graphical interface.

**Applications.** Linux programs installed in advance so that Claude can complete tasks with them. Firefox, LibreOffice, text editors and file managers are examples.

**Tool implementations.** Integration code that sits between Claude's requests and the sandbox. Claude asks for something abstract, such as "move mouse" or "take screenshot", and this code performs the actual operation in the virtual environment.

**Agent loop.** The program that handles communication in both directions. It passes Claude's actions to the environment and returns the results, such as screenshots and command outputs, to Claude.

## How the terms fit together

Take a request to click the Firefox address bar. The agent loop receives a `left_click` call from Claude and hands it to a tool implementation. That code performs the click on the Xvfb display, where Firefox runs in a window that Mutter manages. The loop then reports the result to Claude. The first three parts make up the desktop that Claude works in, and the last two carry requests in and results out.